The IT administrator at a small publishing house has an integration secret from Notion, and the editors are waiting for Claude to answer questions from their style guide. He needs to know where the secret goes.

It goes into Claude Tag's Notion connector. He opens **Organization settings > Claude Tag > Claude's connectors**, clicks **Add** and selects **Notion**. In the connect form he enters the secret under "Claude's integration secret"; "Allowed websites" is already preset to `api.notion.com`. If the form offers to include the Notion plugin, he leaves that box selected. Clicking **Connect** saves the connector.

One check belongs before that last click. The first credential added for a service from the **Claude's connectors** tab is on in every workspace and channel as soon as it is saved, so any narrower reach should be sorted out first.